**Can't find the search result citation accessor in the Claude C# SDK**

*`TryPickCitationCharLocation` works for me. I followed the same pattern for search results, swapping in `SearchResultLocation` at the end, and there's no such method. Is it missing?*

The method exists, with an extra "s" in its name. On `TextCitation`, the union type for each entry of `TextBlock.Citations` in the Anthropic C# SDK, the two search-related accessors use the plural `Citations`:

- `TryPickCitationsSearchResultLocation`
- `TryPickCitationsWebSearchResultLocation`

The other three, for character, page and content block locations, use the singular `Citation`:

- `TryPickCitationCharLocation`
- `TryPickCitationPageLocation`
- `TryPickCitationContentBlockLocation`

If you switch on `citation.Value` instead, watch for the same spelling in the type names: the search result case is `CitationsSearchResultLocation`, while the plain text case is `CitationCharLocation`.